Effort, which regulates the number of tokens Claude spends on a response, is listed only for the Messages API on two platforms: Claude Models on Google Cloud (Google managed) and Microsoft Foundry (hosted on Anthropic). Both support it for Claude Fable 5.2, Claude Mythos 5.2, Claude Fable 5.1, Claude Mythos 5.1, Claude Fable 5, Claude Mythos 5, Claude Opus 5.6, Claude Opus 5.5, Claude Opus 5, Claude Opus 4.8, Claude Opus 4.7, Claude Opus 4.6, Claude Opus 4.5, Claude Sonnet 5.6, Claude Sonnet 5.5, Claude Sonnet 5, Claude Sonnet 4.6 and Claude Haiku 5.5.